**`--trust-workspace false` on self-hosted runners**

`--trust-workspace false` limits which repository settings a Claude Code self-hosted runner honors. Claude Code 2.1.326 (November 16, 2026) changed runners under this option to ignore more repository settings than before. Values that are ignored at the repository level should be set in user settings or managed settings instead.